**Q: I saw Product Hunt listed in the Claude marketplace. What is it for?**

Product Hunt is a plugin in the Claude marketplace, listed at claude.com/marketplace/plugins/product-hunt. Its listing describes four uses. You can explore more than a decade of Product Hunt launch history, compare tools using reviews from the Product Hunt community, discover startups worth researching, and create and manage your own launches in Claude. The first three are about finding and assessing products that other people have launched. The fourth is for sharing something with the Product Hunt community yourself. The listing page carries an "Add to Claude" link.